Before writing a loop that reads Claude's `navigate` and `left_click` calls and answers each one, consider which language the project uses. Handling the calls of `browser_toolset_20260801`, the Claude API's browser use tool, in your own code is a valid implementation, but it is only one of two. Python and TypeScript developers should begin with the other: the browser toolset class in the SDK, a beta component that the SDK's tool runner is able to drive.